Optiver's C to C++ migration rewrote a large options trading system through roughly 10 million line changes. Engineers used Claude Code to build a tool that rewrote the code automatically, and the tool made nearly all of those changes. When tests caught a problem, coding agents fixed it. Agents also did most of the code review while engineers checked their work. One engineer oversaw the whole project, which took several months. Optiver estimates the same job would have taken several years just two years earlier.